# Worked example: analyzing a spreadsheet in Chat on Claude Desktop 3P

A user of Claude Desktop on third-party (3P) opens a Chat conversation inside a project, attaches a spreadsheet, and asks for totals by month. Advanced file analysis, which lets Claude run code in a local sandbox, is on.

**The turn begins.** Files are attached, so the VM starts at the start of the turn. The only other trigger for Chat is the first analysis call. It is the same isolated local VM that tasks use, though the environment is intentionally narrower than a task's sandbox.

**Claude parses the file.** Spreadsheets and PowerPoint files need parsing, so Claude runs code against the attachment. Without advanced file analysis, Chat could read attachments only in natively understood formats. Each command runs independently.

**What the code can see.**

- The attached spreadsheet, read-only
- The scratch directory, writable, where Claude can save a summary file
- The conversation's transcript and saved tool results, such as connector results, read-only
- The memory that the conversation uses, read-only
- Reference material bundled by the app, read-only
- The project's folders, read-only, unless a restricting rule for `"Read"`, `"Grep"`, or `"Glob"` was set when the conversation started

Other user folders, and other sessions' working directories and transcripts, are out of view. The conversation's own transcript and tool results can still contain text that Claude read from the user's other chats and tasks.

**Where the content goes.** Local execution doesn't keep the figures on the device. File content leaves by the same routes as the rest of the conversation, and what Claude reads becomes part of the conversation sent to the configured inference provider.